Connectors are how Claude works directly with your systems in Claude Cowork. You add one connector for each tool that you want Claude to use. Permissions and access stay under your control. In a workflow such as preparing an HR offer package, connecting tools is part of setup, and Claude is more powerful when it has that direct link to your systems.